# Worked example: reviewing a streaming helper for anthropic-sdk-typescript

Consider a hypothetical pull request that adds a helper, meaning hand-written public code on top of the generated client, to the Anthropic TypeScript SDK. The helper streams a response and retries failed requests. A reviewer reads it against the client library rules in the repository's CLAUDE.md and finds five problems.

**It throws on an unfamiliar union variant.** SDK code must never fail on data its version doesn't recognize, because the API adds enum members, union variants and fields. The fix handles the known cases and lets the rest through untouched. This applies above all to streaming and middleware code, where a failure tears down the caller's response.

**Its permission check allows an unknown value.** Permission and security decisions are the exception to passing data through, and an unrecognized value there is a denial.

**It handles two headers the wrong way round.** The draft overwrites a list-valued header and appends to a single-valued one. The list header should be appended to and de-duplicated, and the single-value header should be replaced so that it is never sent twice.

**Its retry loop covers only 429 and 5xx, with unbounded delays and no jitter.** A helper's retry loop follows the client's rules. Statuses 408 and 409 are retryable along with 429 and 5xx, and the delays need both jitter and a cap.

**Its on/off option has three faults.** It can only be switched on, an environment variable overrides it, and its default is undocumented. The option must accept both values so a caller can disable a client-level setting for one request. The environment must not override a value set on purpose unless the caller asks for that, and the doc comment must state the default.